**I'm new to the Product Counsel Plugin in claude-for-legal. Which everyday data words in a ticket will make launch-watcher raise a privacy flag?**

Besides matching patterns in your risk calibration table, the launch-watcher agent flags launch tickets that mention certain privacy keywords. Words about gathering data include "new data", "collect" and "tracking". Health-related words are "health", "medical" and "HIPAA". Terms for personal information are "personal data", "PII" and "user data". The agent also flags tickets describing changes to "terms", "policy" or "agreement". These are part of a longer privacy list in `product-legal/agents/launch-watcher.md`, which has further triggers such as age-related terms.